`inference.thinking_binding` needs a deliberate decision when a self-hosted Claude Managed Agents server runs with `inference.provider: gateway`. There its default is `false`, whereas the default elsewhere is `true`. The setting makes the server send the `thinking.block_binding` field and the `thinking-binding-controls-2026-08-01` beta, and at a gateway it applies only with `format: anthropic-messages`. Turn it on if your model gateway passes both the field and the beta along. While it stays off, models that omit thinking text by default drop their earlier reasoning without an error.